The finance dashboard at a publishing house shows an editor with a Claude Enterprise cap of $75,000, and the controller is alarmed. The developer had printed the API value with a dollar sign in front of it.

Both the Spend Limits API and the Usage and Cost Analytics API express every monetary value as a decimal string in minor units, such as cents. A USD limit with `amount="75000"` is therefore $750. The rule holds when writing too. This Python SDK call sets a $750 per-user limit:

```python
client = anthropic.Anthropic()

spend_limit = client.beta.organization.spend_limits.set(
    scope={"type": "user", "user_id": "user_01AbCdEfGh"}, amount="75000"
)
```

For display, the dashboard parses the string and divides USD values by 100. The call uses the `client.beta` namespace and an Enterprise Admin API key with `write:spend_limits`, and it works only for Claude Enterprise organizations.